**How do I retire the old project after a no-gap MCP tunnel change?**

*Claude Enterprise, Docker Compose. The new project passed testing. Is `down` on the old one all that's left?*

You also need to record the new project's name. In the deployment directory and the same shell, where `OLD` and `NEW` hold the first and second project names, run:

```bash
docker compose -p "${OLD:?}" stop tunnel-client && docker compose -p "${OLD:?}" down &&
  sed -i."${NEW:?}" '/^COMPOSE_PROJECT_NAME=/d' .env && rm ".env.$NEW" &&
  printf '\nCOMPOSE_PROJECT_NAME=%s\n' "$NEW" >> .env && unset OLD NEW
```

The command stops the old tunnel client and removes the first project. It then replaces any `COMPOSE_PROJECT_NAME` line in `.env` with the new name and clears both variables. After it finishes, `docker compose ps` lists the new project's containers.